Pricing multipliers on the Claude API are the factors applied to base prices for particular kinds of usage, with cache write rates and the batch discount as two examples. Any quoted multiplier is current only as of the time it was written down and can change later. Before computing a savings ceiling, meaning the most that a given cost lever could save on a workload, confirm each multiplier against Anthropic's current Pricing page and use the value shown there.